Kwame, an IT operations lead at a research lab, wants a report of how much storage an export of Claude chat attachments would take, broken down by file type. His draft report shows blank types and breaks when it sums sizes.

Both numbers come from the Claude Compliance API's Get file metadata endpoint, `GET /v1/compliance/apps/chats/files/{claude_file_id}`. The `mime_type` field is the MIME type of the file's preferred downloadable variant, such as `application/pdf`. It may be null for files with no downloadable content, for example code-interpreter outputs. The `size_bytes` field is the size of that same variant in bytes, and it is null if the size is unknown.

Kwame groups files with a null `mime_type` into their own row and counts files with a null `size_bytes` separately, so that they stay out of the sum.